For two years, a backend team lead has watched a runtime upgrade slip down the backlog because a pile of old code in another language has to be rewritten first. Nobody can spare the weeks. He wonders whether an AI model could shrink that job.

Anthropic's case study of Stripe, a Claude Code customer, describes a comparable case. A Stripe team used Claude models to migrate 10,000 lines of Scala to Java in four days. The same project had been estimated at ten engineering weeks by hand. The migration enabled a newer version of the JDK, the Java Development Kit, and with it performance improvements that had been stuck behind the manual effort required. The ten-week figure is an estimate, and the case study offers the project as one concrete example from a single team.